# Decision guide: example server, custom connector or directory listing for an MCP App

An MCP App is interactive UI that an MCP server renders in a Claude conversation. The right setup depends on what you want to find out.

**To see how an MCP App behaves, use an example server.** The `modelcontextprotocol/ext-apps` repository publishes servers that start locally through `npx` and connect through Claude Desktop's configuration file, each with a ready-made snippet. Choose by interest:

- For data visualization, Customer Segmentation offers scatter charts and clustering analysis.
- For geography, Map is an interactive 3D globe viewer that uses CesiumJS.
- For graphics, ShaderToy compiles and displays GLSL shaders in real time.
- For music, Sheet Music renders ABC notation and plays audio interactively.

An unpinned entry suits a short trial, since `npx` fetches the newest published version every time. For an entry you keep, name a version, as in `@modelcontextprotocol/server-map@2.0.1`.

**To test app tools, entry points or embedded websites, use your own server as a custom connector.** App tools let Claude change the app's display, entry points open the app from the **Artifacts** page, and embedded websites load your site in an `<iframe>`. All three need a remote server, which rules out the examples, because Claude Desktop runs those locally. A server on your machine must be exposed through a tunnel before you add it. Your organization also needs access, which not every organization has.

**To give directory users entry points or embedded websites, you need a Verified listing.** Installs from a Community listing receive neither feature, even when both worked in your custom connector tests.